Search results suited to a user in San Francisco come from telling the Claude API web search tool where that user is. The location can name a city, a region or state, a country as a two-letter ISO 3166-1 alpha-2 code, or a time zone as an IANA ID, and any one of the four is sufficient. These go in the tool's `user_location` object, whose `type` must be `approximate`. An unsupported `country` code is rejected with a 400 error.

```json
{
  "type": "web_search_20250305",
  "name": "web_search",
  "user_location": {"type": "approximate", "city": "San Francisco", "country": "US"}
}
```